**`/schedule` in a signed-out Claude Code session**

`/schedule` manages cloud scheduled tasks (research preview) and needs a claude.ai subscription. When you are fully signed out of Claude Code, with no API key or other credential, and feature-flag fetching is enabled, the command responds:

```
/schedule requires a claude.ai subscription. Run /login to sign in with your claude.ai account.
```

Before v2.1.268, a signed-out session got the message shown for a Console API key: `/schedule is available with Claude for Enterprise — ask your admin about migrating from API-key access`.